**Out of research credits just before a conference**

A researcher whose free Anthropic API credits suddenly run out ahead of a major conference has a problem that needs a fast response, and email is the route for it. Checking the FAQ of the External Researcher Access Program comes first, because questions that it already answers get no reply from Anthropic. Urgent matters that the FAQ leaves open can be sent to researcheraccess@anthropic.com.